Under the title "Model IDs and versioning", Claude Platform describes how aliases and pinned snapshots of Claude models work. The same page also covers model IDs themselves, the identifiers such as `claude-sonnet-5` that name Claude Sonnet 5 on the Claude API. All three topics are treated at one address: https://platform.claude.com/docs/en/about-claude/models/model-ids-and-versions.